**Q: How long do transcripts stick around for Claude Managed Agents sessions that use async tools? Does zero data retention apply?**

Transcripts persist until you delete them, because sessions are stateful resources. Async tools in Claude Managed Agents, the beta feature that lets an agent keep working and responding while its tool calls run, are not eligible for zero data retention (ZDR).

One exception exists: self-hosted Managed Agents under Legacy ZDR. Outside that case, treat a session with async tools as not covered by ZDR, and delete transcripts yourself once you no longer want them kept.